A user with no data warehouse connected still has three routes to an analysis. They can paste the results of a query, upload a CSV or Excel file, or describe their schema and then run queries that Claude writes for them. On that third route, dialect-specific best practices come from the `sql-queries` skill. Asking for data this way is what the `/analyze` skill in Anthropic's Data Analyst plugin directs Claude to do.